# Reply to a network ticket: what access does an environment worker need?

**Ticket:** "The application team wants a server for a Claude Managed Agents self-hosted sandbox. Which connections should we allow?"

**Reply:**

Allow outbound HTTPS from the server. The process running there, called an environment worker, needs nothing more, because it polls a work queue for sessions. The team plans to use the `ant` CLI worker on the Claude API, so please provision Linux or macOS with `/bin/bash` present at exactly that path. The feature is in beta.

Some background explains the traffic. A Managed Agents agent normally executes its tools in cloud sandboxes that Anthropic manages. An environment created with `config={"type": "self_hosted"}` moves tool execution, files and network egress onto our infrastructure, while the agent itself keeps running at Anthropic. For each session you can expect this sequence:

1. The team creates a session aimed at the environment, and Anthropic places it in the queue as a work item.
2. Our worker claims that item, then fetches the agent's skills and the session's memory stores.
3. Claude, on Anthropic's side, asks for tool calls. The worker executes each one on this server and posts the result back.

Step 3 means that tool inputs and outputs do cross our boundary. They go to Managed Agents so that the model can read results and pick its next action.

For secrets, provision two variables on the server: `ANTHROPIC_ENVIRONMENT_ID` and `ANTHROPIC_ENVIRONMENT_KEY`, the key that authenticates the worker to its queue. Do not copy `ANTHROPIC_API_KEY` there. Agent tool calls run on this server and could read it. The developers keep the Claude API key on their own machines, where they create sessions and read queue stats through the `ant` CLI or an SDK.